A clinic paralegal has been asked to gather paperwork for a professor who will set up the clinic's AI tools on Monday, and he doesn't know what to pull. The professor will be running the cold-start-interview skill of the legal-clinic plugin, from Anthropic's claude-for-legal repository. That interview collects what it calls seed documents, the clinic's own materials, from the professor:

- the clinic handbook;
- filing guides;
- local court rules;
- the intake form or forms;
- one scrubbed example file.

With those five items ready, the professor runs `/legal-clinic:cold-start-interview`. In the full version of the setup, handbook content feeds `/ramp`, the command that students run to onboard, and local court rules feed `/draft`.